**Q: Which httpx-aiohttp release is bundled in anthropic-sdk-python, and under what license?**

Version 0.2.0. The Anthropic SDK for Python carries a vendored (copied-in) httpx-aiohttp, the library hosted at https://github.com/karpetrosyan/httpx-aiohttp. Its copyright line reads © 2025, Karen Petrosyan, and its license is BSD-3-Clause. The full license text sits in the `LICENSE` file inside the vendored directory, `src/anthropic/_vendor/httpx_aiohttp/`. That file is separate from the SDK's own license: the README states that the project is licensed under the Apache License, Version 2.0, while versions released before the change from the MIT License, and third-party contributions merged before it, remain under MIT.